To resume a half-finished bucket connection in the Claude Console, go to Data retention (https://platform.claude.com/data-controls/retention), choose **Organization** at the top of the page, and click **Finish setup**. A fresh connection begins in the same place with **Connect storage**, under **Storage destinations**. Both buttons lead to the dialog that connects a bucket in your own cloud account for customer-owned storage in the Enterprise Frontier Safeguards beta. The record that the Console holds for your bucket is called a storage destination.